**Why MCP Events has three delivery modes**

The Events extension for the Model Context Protocol (MCP), defined in SEP-3415 (created 2026-10-05), offers poll, push and webhook delivery because the deployments that need events are disjoint. A stateless or serverless server cannot hold a connection per subscriber. A client behind NAT has no public endpoint at which to receive a callback. A client that is sensitive to battery use or cost should not poll. A single mechanism would strand at least one of these deployments.